**Tool call test for a new MCP tunnel route**

A tool call test is the way to confirm that a route on a Claude Enterprise MCP tunnel works. It comes last when adding an MCP server. By then the route, which maps a name to the server's internal URL, has been added and applied on the tunnel stack, and an Owner or Primary Owner has added the server's custom connector in claude.ai. Testing the tunnel with a tool call verifies the result.